# Troubleshooting: logging out of Claude sessions

**I can't find a way to log out of all devices in the Claude app on my phone.**
The Claude mobile apps for iOS and Android don't currently include this option. Signing out of your Claude account across all devices is done on the web version of Claude, under Settings > Account, which you can reach at claude.ai/settings/account.

**I want to see where Claude Code is signed in.**
Check Settings > Account first. If you authenticated into Claude Code with your Claude account, those sign-ins appear there alongside your other sessions. You can log out of them from the same place.

**My Claude Code sign-ins don't appear in Settings > Account.**
Go to Settings > Claude Code, which is where you manage Claude Code authorization tokens when the sign-ins aren't listed under Account. Click the trash can icon to remove a token. Doing so logs you out of Claude Code.

**I need to log out of all sessions, but I can't sign in to my Claude account.**
The logout steps begin with signing in at claude.ai, so being locked out means you can't complete them yourself. Contact the Support team instead. Open any Claude Help Center page and click the message icon in the bottom right. The Help Center article "How to get support" has additional information.